**Writing a type for deployment run records. Which fields does each one have?**

Each item in the `data` array from List Deployment Runs (`GET /v1/deployment_runs`, beta, Claude API Managed Agents) has eight fields:

- `id`: the run's unique identifier (`drun_...`).
- `agent`: a snapshot of the agent when the run fired.
- `created_at`: when the run record was persisted, as a date-time.
- `deployment_id`: the deployment that produced the run.
- `error`: an error object on creation failure, otherwise null.
- `session_id`: populated on success, otherwise null.
- `trigger_context`: what triggered the run, a schedule or a manual start.
- `type`: always the string `"deployment_run"`.

Make `error` and `session_id` nullable in your type, since exactly one of the two is non-null on any run.